# Handover note: configuration of our two agent hosts

You are inheriting a self-hosted deployment of Claude Managed Agents (beta). It has one worker host running the `ant` CLI and one webhook handler host.

**Worker host.** We export two values and then start the poller:

```bash
export ANTHROPIC_ENVIRONMENT_ID="..."
export ANTHROPIC_ENVIRONMENT_KEY="..."
ant beta:worker poll --on-work ./start-sandbox.sh
```

The ID determines which environment's queue this worker serves, and the key authenticates it to that queue. The flags `--environment-id` and `--environment-key` are the alternative way to provide them. `ANTHROPIC_BASE_URL` is unset because we use the default API endpoint. It is optional, and if the endpoint ever needs overriding, the worker host is where to set it.

**Inside `start-sandbox.sh`.** The poller calls this script for each work item that it claims. The item arrives as JSON on standard input. The script can also count on four variables from the poller: the environment ID and key shown above, `ANTHROPIC_WORK_ID` for the claimed work item, and `ANTHROPIC_SESSION_ID` for the session that the item represents. You don't need to set those last two, because the poller provides them for each item.

**The variable to watch.** `ANTHROPIC_WORK_SECRET` holds the work item's secret for its session. The poller never sets it, so forwarding it is our responsibility. Preserve that step whenever you edit the script.

**Webhook handler host.** `ANTHROPIC_WEBHOOK_SIGNING_KEY` is set on this machine, where it is used to verify incoming webhook payloads.